`session.Close()` ends the connection to an MCP server, and its timing matters when that server's tools are used by the beta tool runner in the Claude API Go SDK. The session has to remain open until the runner is done. Deferring the call right after a successful connect keeps it alive for the rest of the function:

```go
session, err := mcpClient.Connect(ctx, &mcpsdk.CommandTransport{Command: exec.Command("mcp-server")}, nil)
if err != nil { log.Fatal(err) }
defer session.Close()
```